Free API plans and paid API plans are each supported by the official MCP server that ipgeolocation.io lists in the Claude marketplace. Support is therefore not limited to paid plans. The plugin that makes this statement, in the words "Supports free and paid API plans," is the IPGeolocation.io MCP Server.